**Which platforms give the fewest choices for a thinking budget?**

*I want to test against the most restrictive deployment targets first.*

Start with Amazon Bedrock (the offering that isn't bedrock-runtime) and Microsoft Foundry hosted on Azure. They tie for the narrowest support of extended thinking, the legacy mode where each request carries `budget_tokens`. Both offer it through the Messages API on a single model, Claude Haiku 4.5, with the status available.

Four models found elsewhere are missing from their extended thinking lists: Claude Opus 4.5, Claude Opus 4.6, Claude Sonnet 4.6 and Claude Mythos Preview. Don't generalize by vendor name, though. Amazon Bedrock (bedrock-runtime) and Microsoft Foundry hosted on Anthropic are separate offerings, and each lists Claude Opus 4.5 and Claude Haiku 4.5 as available, plus the two 4.6 models as deprecated.